**Field guide: what looked different on screen in Claude Code 2.1.337**

Someone who updated to Claude Code 2.1.337 on or after December 4, 2026 met several visible changes. This guide sorts them by where they appeared.

**In the conversation.** A ∷ mark began to open most warnings, errors and notices. Its purpose was to make those messages easier to distinguish from what Claude itself writes in reply.

**In the VS Code extension.** A proposed diff, the view of an edit that Claude wants to make, changed in two ways. Its Accept and Reject icons showed immediately beside a Claude tab. Saving the diff counted as accepting the edit, and no click inside the diff was needed beforehand.

**In mods.** Mods, which run their own code and can display a pane, gained these features:

| Feature | What 2.1.337 added |
|---|---|
| Pane | `overflowY="scroll"` |
| `ui.key` | Unbound chords |
| `Progress` | A spinner while it is running |
| Markdown | Clickable file paths |
| `Button` | Picture cards: `Box` and `Image` elements held as one control, in the terminal |

Each change has its own scope. The diff behavior belonged to the VS Code extension, picture cards were added for the terminal, and the ∷ mark applied to most warnings, errors and notices and not to every one. Running `claude --version` shows whether an installation has reached 2.1.337.